**Is there a cap on sessions when listing by project?**

*Q: Our export passes several projects to the Claude Compliance API remote session list. Each ID is fine, but the batch fails with "too many sessions". What's the limit?*

The limit is 5,000 sessions, counted across all the projects you name. If the projects in `project_ids[]` together hold more than that, `GET /v1/compliance/apps/sessions/remote` returns a 400 `invalid_request_error` saying they have too many sessions to list by project.

You have two ways forward. Send fewer projects per request, or drop `project_ids[]` and match on the `claude_project_id` that each session carries. When the request names just one project, the message's second sentence begins with `List without project_ids[]`. The unfiltered list leaves out some sessions, so its results can be incomplete.